**Okay, my Unity app is finally in a Zoom Video SDK session, which took me all afternoon! What is it supposed to do now, and how does what happens in the session show up in my scene?**

According to the Unity Lifecycle Workflow document in the Zoom plugin's Video SDK skill, two jobs follow the join. First, you start and stop local media through the Unity wrapper's APIs, using the SDK wrapper you initialized before joining. Second, you apply participant and media updates to your Unity scene objects. The document's flowchart shows this phase as "Map state to Unity scene/UI" followed by "Handle media and participant updates," and the next stage is leaving the session.